**`sandbox.network.allowedDomains`**

The `sandbox.network.allowedDomains` list names hosts (websites or servers) that commands in Claude Code's Bash sandbox may reach. Adding the host to this list is the first fix when a sandboxed command fails with `CONNECT tunnel failed, response 403` or `Connection blocked by network allowlist`. Should the request keep failing afterward, the next step is to ask Claude why the sandbox network proxy refused the host. Where an organization requires Bash sandboxing, save the entry in `~/.claude/settings.json`.